"False alarm," writes a developer at a board-game rules assistant, attaching a screenshot of fresh objects in the company's bucket. Anthropic had reported a failure that morning, and she is about to mute the alert.

Working writes don't prove the alarm wrong. `external_storage.failed`, an organization webhook event on the Claude API (beta, header `webhooks-2026-10-07`), fires when a customer-owned storage bucket fails Anthropic's daily check. A changed setting, such as an added lifecycle rule, also fails that check, even while objects continue to arrive.

The event doesn't state a cause. She gets the bucket with `GET /v1/organizations/external_storage/{external_storage_id}` (Admin API key or `org:admin` token, header `anthropic-beta: efs-2026-10-01`). If `status.healthy` is `false`, she tells the Anthropic account team once and, since writes succeed, compares the bucket's settings with their earlier state to find what changed.